**Review: four draft messages for the MCP Contributor Discord**

A colleague new to the Model Context Protocol (MCP) project asked for a check of four drafts before posting them at discord.gg/modelcontextprotocol.

**Draft 1:** "We just launched our hosted product for MCP. Sign up today!"
*Verdict: do not post.* Marketing products or services is not allowed on this server. A vendor may be mentioned only as an example that is relevant to the MCP specification, and this message has no specification point to illustrate.

**Draft 2:** "I think I found a security hole in the protocol. Details below."
*Verdict: do not post, in any public channel.* Vulnerabilities are reported through security advisories, following the MCP Security Policy. Move the details there.

**Draft 3:** "Has anyone considered adding this capability to the protocol? Here is my reasoning."
*Verdict: post.* Discussion of the protocol and its design starts on Discord, as do ideas, feature requests and questions. The server exists for real-time coordination among people who work on MCP and its projects, across working groups, interest groups and SDKs. Responses are best-effort, so an answer may not come quickly.

**Draft 4**, addressed to `#general`: "Several of us would like to form an interest group on this topic."
*Verdict: post, but change the channel.* New groups, whether working groups or interest groups, are proposed in `#wg-ig-group-creation`.